The morning after an outage, Kwame has to write the review that his whole department will read. If an automated responder took part overnight, he needs to see what it did, and a one-line summary would not be enough for him.

For an agent like the one in Anthropic's webinar "Cooking with Claude: Building an SRE Incident Response Agent", the place to look is the Console. The webinar builds a site reliability engineering (SRE) incident response agent with Claude Managed Agents and shows it working "with full observability in the Console". Observability is the ability to see what a system is doing. Viewers learn to read the full session trace in the Console, a trace being the record of a session's activity. That trace is what Kwame would open when preparing his review.